**Troubleshooting: claude.ai skills are missing from a Claude Code terminal session**

*Symptom.* A skill is enabled for your claude.ai account, but it does not show up in Claude Code in the terminal.

*Confirm it first.* Run `/skills`. Skills downloaded from the account, called synced skills, are listed under `claude.ai sync`. `/context` groups them under the same label, and the `/` command menu marks them as coming from claude.ai. If they are absent, work through these checks.

1. **Version.** Terminal sessions sync only on Claude Code v2.1.273 or later. The download runs in the background when the session starts.
2. **Credential.** A session with no claude.ai credential, such as one with only an API key, does not sync. Neither does a session that has only `CLAUDE_CODE_OAUTH_TOKEN` and no account in `~/.claude.json`. Setting the `CLAUDE_CODE_SYNC_SKILLS` environment variable changes neither case.
3. **The two prerequisites.** When `CLAUDE_CODE_SYNC_SKILLS` is not set, the session needs a `/login` sign-in with your claude.ai account and it also needs feature-flag fetching. One without the other is not enough.
4. **Restart.** If you ran `/login` partway through the current session, syncing has not begun. Restart Claude Code.
5. **Telemetry variables.** `DISABLE_TELEMETRY` and `DO_NOT_TRACK` turn feature-flag fetching off. If one of these is all you set, syncing still works on v2.1.341 or later. That allowance ends if `ANTHROPIC_BASE_URL` also points at a host other than Anthropic's, in which case the session cannot sync.

After fixing a cause, start a new session and look at `/skills` again.